# `internal_numbers` and `callout_countries` scopes for SIP Connected Audio

`internal_numbers` and `callout_countries` are two resources in Zoom's SIP Connected Audio granular OAuth scopes, as recorded in `granular-scopes.md` of the partner-built Zoom plugin for Claude (anthropics/knowledge-work-plugins). Internal numbers have four scopes, for listing, adding, updating and deleting. Internal call-out countries have three, for listing, adding and deleting. Each string below is listed with `:admin` or `:master` appended.

```
sip_connected_audio:read:internal_numbers
sip_connected_audio:write:internal_numbers
sip_connected_audio:update:internal_numbers
sip_connected_audio:delete:internal_numbers
sip_connected_audio:read:callout_countries
sip_connected_audio:write:callout_countries
sip_connected_audio:delete:callout_countries
```